Handed a peer comparison to check, a finance manager wants every margin traceable to numbers on the same sheet. The comps-analysis skill in Anthropic's anthropics/financial-services repository gives Claude simple ratio formulas for a comparable company analysis, using row 7 as the example:

```excel
// Core ratios - these are always calculated
Gross Margin (F7): =E7/C7
EBITDA Margin (H7): =G7/C7

// Optional ratios - include if relevant
FCF Margin: =[FCF]/[Revenue]
Net Margin: =[Net Income]/[Revenue]
Rule of 40: =[Growth %]+[FCF Margin %]
```

Gross Margin and EBITDA Margin appear in every analysis. FCF Margin (FCF is free cash flow), Net Margin and Rule of 40 are added only when relevant. The skill's "Golden Rule" keeps things simple: every ratio should be something divided by revenue, or something divided by another value from that same sheet.